Priya is preparing a market briefing for her consulting firm and needs one example of a large software vendor that has put AI models behind real product work, with the company's size and its cloud partner stated clearly.

Anthropic's Atlassian case study gives her that example. Atlassian is a large software company based in Australia. It makes Jira, Confluence and more than 20 other products that teams use to plan, build and ship work together, and over 350,000 customers worldwide use them. According to the case study, AI is now built into everything Atlassian ships, and Claude handles the most complex and long-running of that work, running on a platform built with Google Cloud. In her briefing, Priya attributes the claim about Claude's role to the case study.